**Keeping plugin state across updates in Claude Code**

Plugin authors who need state to outlast a plugin update got a place for it on March 17, 2026, when Claude Code 2.1.78 introduced the `${CLAUDE_PLUGIN_DATA}` variable. Removing the plugin with `/plugin uninstall` asks the user first before that state is deleted. Authors who bundle agents with a plugin received something too: from that release, the frontmatter (the metadata block at the top of the file) of a plugin-shipped agent could include `disallowedTools`, `maxTurns` and `effort`.